Shift+Enter and Ctrl+Shift shortcuts reached more Claude Code users on September 11, 2026, when version 2.1.269 improved keyboard support over SSH and in unrecognized terminals. People running foot, or Alacritty at version 0.16 or later, were among those who benefited. What qualified a terminal for these shortcuts was that it answers the kitty keyboard query.